# Questions About the End of a Claude API Stream (TypeScript SDK)

**How do I wait for a streamed reply to finish?**
Await `stream.finalMessage()` on the object returned by `client.messages.stream()`. Although the content was delivered in pieces, the call gives back the complete `Anthropic.Message` object.

```typescript
const stream = client.messages.stream({
  model: "claude-opus-5-6",
  max_tokens: 64000,
  messages: [{ role: "user", content: "Summarize the water cycle" }],
});

const message = await stream.finalMessage();
```

**Can I build my own promise around the stream's `.on()` listeners instead?**
Don't. Wrapping `.on()` events in `new Promise()` duplicates a job that the SDK already does. A stream can complete, fail with an error, or be aborted, and `finalMessage()` deals with each of those states internally.

**Is the text I have received always the whole answer?**
No. When a stream is interrupted, what has arrived so far may be incomplete. Code that displays or saves text as it streams has to handle such partial responses rather than assume that the accumulated text is finished.

**Which event tells me how many tokens were used?**
Read `message_delta`, the event for message-level updates. It contains the usage information, so it is the one to watch when tracking token consumption during a stream.

**Does the very last event carry any totals?**
It does not. On the wire, where the Claude API sends Server-Sent Events, the closing `message_stop` event holds nothing but `{"type":"message_stop"}`.

**Where does the message ID come from?**
It comes from the other end of the stream. The opening event, `message_start`, carries the message object:

```
event: message_start
data: {"type":"message_start","message":{"id":"msg_...","type":"message",...}}
```